A ferry company's developer runs a timetable question-answering service on the Claude API, and the company already keeps its other encryption keys in Azure. She wants the key for its Claude data to be one the company creates too, and she needs an outline of the work before planning it.

Customer-managed encryption keys (CMEK) backed by Azure Key Vault do this, on both Claude Platform and Claude Enterprise. The work has three stages. First, someone creates a key in the company's own Azure vault. Next, Anthropic's multitenant application, `anthropic-cmek-client-us`, is given access to that key through a role assignment. Last, the key is put to use in Claude, where it is added and attached. Whoever does that final stage needs the vault URI, the key name, and the tenant ID from the Azure side.